While wiring employees' asks for extra Claude usage into a helpdesk board, Mei-Ling sketched two pieces of logic: one to merge several open asks from the same person, and one to reopen a closed ticket if the decision flips later.

Neither piece is needed with the Claude Enterprise Admin API, which is in public beta for Enterprise organizations with usage credits enabled. The asks she is tracking are spend limit increase requests, created when a member clicks "request more usage" in claude.ai. Each has a status of `pending`, `approved` or `denied`. A member has at most one `pending` request at a time, so the board never holds two open cards for one person. Both `approved` and `denied` are terminal, so a request that reaches either status stays there. Mei-Ling can close the ticket permanently once she reads one of those two values.